**Creating a Managed Agents session and starting work in one request**

One call can both create a session in the Claude Managed Agents beta and set the agent working, with no separate send-events request for the first message. Up to 50 events can travel with the creation request. They are validated as a group, so the valid ones are not accepted on their own when another is invalid. The CreateSession field that carries them is `initial_events`.

```json
{
  "initial_events": [
    { "type": "user.message", "content": [{ "type": "text", "text": "Summarize the open bugs." }] }
  ]
}
```